**Q: I've got a few years of daily numbers and no idea where to start. What patterns over time does the `/explore-data` skill go looking for?**

For time series data, it names six temporal patterns. The `/explore-data` skill is the dataset-profiling command in the data analyst plugin of Anthropic's knowledge-work-plugins GitHub repository, and it tells Claude to look for the following:

- **Trend**: sustained upward or downward movement.
- **Seasonality**: patterns that repeat weekly, monthly, quarterly or annually.
- **Day-of-week effects**: differences between weekdays and weekends.
- **Holiday effects**: drops or spikes around known holidays.
- **Change points**: sudden shifts in level or trend.
- **Anomalies**: individual data points that break the pattern.

The last two differ in scope, since a change point shifts the level or trend while an anomaly is an individual point.